# Four Variables, Four Origins: Comparing macOS Video SDK Settings in the Zoom Plugin

Environment variables for a macOS Zoom Video SDK app do not all come from one place. The partner-built Zoom plugin for Claude, published in the GitHub repository anthropics/knowledge-work-plugins, records an origin for each variable in the macOS reference of its Video SDK skill. Four of them show the range.

**From Zoom Marketplace.** `ZOOM_VIDEO_SDK_KEY` is required and serves the Video SDK app credential pair. A developer looks it up under Zoom Marketplace -> Video SDK app -> App Credentials.

**From the backend.** `VIDEO_SDK_TOKEN_ENDPOINT` is also required, but its value comes from the developer's own backend deployment config. It holds a URL, namely the address from which the desktop app fetches its token.

**From the app's workflow.** `VIDEO_SDK_SESSION_NAME` is a runtime value that acts as the session/topic identifier. The app's workflow generates it.

**From the user profile.** `VIDEO_SDK_USER_NAME` is likewise a runtime value. It supplies the display name shown in the session and is taken from the application's user profile.

The four divide along two lines. By status, the key and the token endpoint are marked "Yes" for required, while the session name and the user name are marked "Runtime". By origin, only the key among these four is found in Zoom Marketplace. The other three come from the developer's side: the backend deployment config, the app workflow and the application's user profile.